Get Organization Webhook Endpoint is an operation in the Claude API that retrieves a single organization webhook endpoint by its ID. It is called as `GET /v1/organizations/webhooks/{webhook_endpoint_id}`, with the endpoint's ID placed in the path. The operation is a beta API, so each call has to carry the header `anthropic-beta: webhooks-2026-10-07`. An organization webhook endpoint is one owned by the organization itself and not by one of its workspaces. The feature is not available to organizations with HIPAA readiness enabled.